A developer at an online bookshop has built a chat helper for customers. He has two worries. Visitors might type instructions meant to hijack the helper, and automated scripts keep hammering the site. He wants to know whether one plugin addresses both.

The Arcjet plugin in the Claude marketplace names both jobs. According to its listing, Arcjet does four things: "Detect prompt injection, authorize agent tool calls, redact sensitive data, and block bots and abuse." Prompt injection is the first of his worries, text crafted to steer an AI away from its instructions. Blocking bots and abuse covers the second. The other two capabilities are authorizing the tool calls that an agent makes and redacting sensitive data. The listing describes these as building blocks called inside the app before an action happens, and it has an "Add to Claude" link for installing the plugin.